**35 seconds and 70 seconds in the MCP tunnel stack**

Two config timeouts govern shutdown in a Claude Enterprise MCP tunnel deployed with Docker Compose: `shutdown_timeout` in the proxy config and `drain_timeout` in the tunnel client config. The Compose file allows more time than either one, giving `mcp-proxy` 35s against `shutdown_timeout: 30s` and `tunnel-client` 70s against `drain_timeout: 60s`. Next to each service's `restart: unless-stopped` line, the key holding that longer duration is `stop_grace_period`.